Ctrl+Backspace should delete the previous word in Claude Code, but on macOS or Linux it may remove just a single character. One cause is a terminal that emits `^H` for the key combination, since Claude Code on those two platforms takes `^H` to mean an ordinary Backspace. If that is what your terminal does, set the environment variable `CLAUDE_CODE_BS_AS_CTRL_BACKSPACE` to `1`.